**I've run planning teams for years. My read is that Anthropic's retail guide treats AI forecasting as an add-on to our current process, not a replacement. Correct? And what's the claimed payoff?**

Correct. Anthropic's Enterprise AI Transformation Guide for Retail says a demand forecasting pilot builds operational confidence because AI augments existing forecasting processes rather than replacing them. It gives two more reasons: recommendations can be validated against historical performance, and implementation can begin with a single category or region.

The value the guide claims includes fewer stockouts, which captures sales that would otherwise be lost, and less excess inventory, which means fewer markdowns. It also cites improved forecast accuracy, category managers shifting from manual number-crunching to strategic assortment decisions, and better margins from higher full-price sell-through.